**The "Chat and Cowork unified" toggle and its role list**

When an Owner turns on the **Chat and Cowork unified** toggle, a list of roles opens, and it selects the custom roles that can have the capability. With unified Claude on for a member, tasks they start in a conversation run in the cloud. If some members should stay on Cowork (local mode), which runs locally in Claude Desktop, the Owner must clear those members' roles in the list before confirming.